`main.cpp`, `buddy.cpp` and `buddies/` sit in the `src/` folder of the claude-desktop-buddy firmware, the code for Anthropic's example ESP32 desk pet. `main.cpp` holds the loop, the state machine and the UI screens. `buddy.cpp` holds the ASCII species dispatch and the render helpers. `buddies/` contains one file per species, and each of those files has seven animation functions.

```
src/
  main.cpp       — loop, state machine, UI screens
  buddy.cpp      — ASCII species dispatch + render helpers
  buddies/       — one file per species, seven anim functions each
```